A push that the Git host turned down can still look successful in the logs of a self-hosted Claude Managed Agents server. Suppose an agent pushes to `agent/fix-tests` and you plan to rely on the result: open that branch on the host and verify it first. The server records pushes in its `git push ref` log line, whose `outcome` may read `ok` for a rejected push.